# Briefing: Skills, Onboarding and Staffing in Anthropic's 2026 Agentic Coding Trends Report

**Engineers' range.** The report argues that AI agents, while handling more implementation work, are making engineers more "full-stack" in their capabilities rather than replacing them. It cites Anthropic research showing that engineers can now work effectively across frontend, backend, databases and infrastructure, including areas where they may previously have lacked expertise. The stated reason is that AI fills in knowledge gaps while humans supply oversight and direction.

**Coordination.** This wider capability, according to the report, enables tighter feedback loops and faster learning. Work that once needed weeks of coordination across teams can become a focused working session.

**Onboarding.** Onboarding here means getting up to speed on a new codebase or project. The report says that the traditional timeline for it began to collapse from weeks to hours in 2025. For 2026, Anthropic anticipates that organizations will learn to use this capability to its fullest, which would change how companies think about talent deployment and project resourcing.

**Surge staffing.** One outcome that the report envisions is dynamic "surge" staffing. Businesses will be able, it predicts, to surge engineers on demand onto tasks that require deep knowledge of a codebase. Organizations can begin to staff projects dynamically, bring in specialists for specific challenges, and shift resources without the traditional productivity dip.

**Status of these claims.** The full-stack finding is presented as research about the present, and the start of faster onboarding is dated to 2025. Full organizational use of fast onboarding is something Anthropic anticipates for 2026, and surge staffing is something it envisions.